**`deniedModels` blocking the default model in Claude Code**

`deniedModels` is a list of blocked models in an organization's managed settings for Claude Code. When it blocks the model that the Default option resolves to, along with every fallback that Default could step down to, a session starting on Default exits at startup. The message names the blocked default model, here `claude-opus-5-5`:

```text
Claude Code can't start: your organization's managed settings block the default model (claude-opus-5-5) in "deniedModels", and none of the models they allow can be used as the default instead. Ask your administrator to update "deniedModels" or "availableModels".
```